**Creating an environment and key for your own workers**

Workers that you operate for a self-hosted Claude Managed Agents server need an environment to serve and an environment key. The Claude Console is not the place to create them. From the top of the release archive, pipe the server API key, stored in `ANTHROPIC_API_KEY`, into the following command, shown with the name `my-env` and the quickstart stack's address:

```bash
echo "$ANTHROPIC_API_KEY" | ./cma-server-admin bootstrap \
  -base-url http://127.0.0.1:8400 -name my-env -key-file -
```

The program doing the work is the server's admin CLI, `cma-server-admin`.